Ranking the options by accuracy helps when Claude Sonnet 5.5 must total figures or apply a rule and return schema-matching JSON through structured outputs with adaptive thinking. At the bottom sit `low` and `medium` effort: ending the system prompt with "Think the problem through before you answer." improves them, at a larger token increase, without matching `high`. Next comes `high` with that sentence, nearly the best for a modest token increase. The top spot, with no added sentence needed, belongs to `xhigh`.